`oauth_anthropic_creds` is an auth type in Claude's MCP client in which a partner provides its `client_id` and `client_secret` to Anthropic, with access gated by user consent. `custom_connection` is a different type: the user supplies the URL and credentials at connect time, a pattern that the auth reference of Anthropic's `build-mcp-server` skill describes as "Snowflake-style". For either type, the reference lists `mcp-review@anthropic.com` as the contact.